**Why a Verified Proof Gets Rewritten: The Presentation Pass in math-olympiad**

The math-olympiad plugin, a competition math solver in Anthropic's claude-plugins-official GitHub repository, separates finding a proof from presenting it. Its reference file presentation_prompts.md describes a "presentation pass": once a proof has been verified correct, a fresh agent that took no part in the discovery looks for the cleanest way to state it. The reason given is that the discoverer "is too attached to the scaffolding."

The file sets its standard by contrast. It calls Aletheia's PDFs beautiful and says raw IMO output is not, and it attributes the difference to a presentation pass. It also notes that Aletheia's own writing drew criticism. The Erdős paper described one Aletheia argument as "somewhat overkill; any f whose inverse is at most [X] would suffice, no need to take the double exponential." Removing that kind of excess is a purpose of the pass.

Two questions in the Presentation Pass Prompt target scaffolding and excess directly. The first, called hindsight shortcuts, asks whether a 3-line argument exists now that the answer is known. The discoverer built machinery in order to find the key step, but the presenting agent already has that step and may be able to discard the machinery. The classic case is a long case-bash, meaning a lengthy check of cases one by one, that collapses once the invariant is spotted.

The second, called overkill, asks whether any bound is stronger than needed or any construction more general than the problem requires. When a double exponential works and a linear function also works, the linear function should be used, because a reader will otherwise wonder what the double exponential is hiding. The rule is to match each tool's strength to the strength of what it proves.